A team that wants to script workspace setup on Claude Platform, instead of clicking through the Claude Console, needs six kinds of operation: create, list and archive for workspaces, plus add, update and remove for workspace members. Workspaces and organization members belong to the organization as a whole, so these calls are organization-level requests. Anthropic provides all of them through the Admin API.